Beekeepers who chat with a hive-keeping assistant complain that every new conversation starts from zero: it doesn't know which colony swarmed in spring or which queen was replaced. The developer's patch is to paste old chats into each prompt.

The memory tool, a Messages API feature, addresses this directly. It lets Claude store information in a directory of memory files and read it back across conversations, so a note about hive three written today is available next month.

The developer doesn't have to build the plumbing by hand. The memory tool helpers in the SDKs handle both the tool's interface and the tool-use loop, which is the cycle of running a tool when Claude calls it and returning the result. The one part left for the app's code to supply is the storage for the files.